Helpers in the Zoom Video SDK are the feature objects fetched from the main SDK singleton, such as the audio helper or the video helper. They control the application's own streams and actions. Other participants' data arrives by a different route, in which the application subscribes to their pipes or canvas. The Zoom plugin's Video SDK Linux guide marks this as a key insight: "Helpers control YOUR streams/actions. To receive others' data, you subscribe to their pipes/canvas."

```cpp
// Start YOUR video
IZoomVideoSDKVideoHelper* video = video_sdk_obj->getVideoHelper();
video->startVideo();
```